**Worked example: polling, fetching and deleting a task (MCP SEP-1686)**

A client runs a long CI/CD pipeline through a Model Context Protocol (MCP) server that follows SEP-1686, the Tasks proposal created on 2025-10-20 and preserved as a historical record of the experimental tasks feature in the `2025-11-25` specification. The client is the requestor and the server is the receiver.

The client generates the task ID `786512e2-9e0d-44bd-8f29-789f320fe840`. A bare number such as `42` would be invalid, since IDs MUST be strings. The ID SHOULD also be unique across the server's tasks, and the server MAY verify that it is not already in use.

The first `tasks/get` poll returns:

```json
{
  "jsonrpc": "2.0",
  "id": 3,
  "result": {
    "taskId": "786512e2-9e0d-44bd-8f29-789f320fe840",
    "keepAlive": 30000,
    "pollFrequency": 5000,
    "status": "submitted",
    "_meta": {
      "modelcontextprotocol.io/related-task": {
        "taskId": "786512e2-9e0d-44bd-8f29-789f320fe840"
      }
    }
  }
}
```

The server chose to include the optional `pollFrequency`, in milliseconds, so the client waits five seconds between polls, as requestors SHOULD. Calling `tasks/result` now would produce an error, because results MUST be returned only for `completed` tasks.

When the status becomes `completed`, the client calls `tasks/result`. The response is dropped, so it calls again, which is permitted while the task remains available.

Finally the client sends `tasks/delete` with `id` 6, the `taskId` in `params`, and the same related-task `_meta`, to remove the task and its results. The server, which could have refused, accepts:

```json
{
  "jsonrpc": "2.0",
  "id": 6,
  "result": {
    "_meta": {
      "modelcontextprotocol.io/related-task": {
        "taskId": "786512e2-9e0d-44bd-8f29-789f320fe840"
      }
    }
  }
}
```